**Q: I edited my agent's tools in the Chat SDK × Claude Managed Agents quickstart and now the chat says "The agent asked for an approval this bridge doesn't handle". How do I get this conversation going again?**

You can't revive that one: the stuck conversation stays stuck. The bridge, the server code that connects the chat to the Managed Agents session, has no approval surface. If the agent config includes an `always_ask` tool or a custom tool, the session stays parked waiting for a confirmation that nothing in the bridge sends.

Fix the config in one of two ways: use `always_allow`, or build the `user.tool_confirmation` round-trip yourself. After that, start a new chat.